**Q: I saw Shopify listed among Anthropic's customer stories. I always thought it was just a website builder for small online shops. Is that right?**

No, Shopify is broader than that in both its customers and its sales channels. Anthropic's case study on Shopify describes it as a platform that powers commerce for millions of businesses worldwide, and those businesses range from first-time entrepreneurs to enterprise brands. The platform lets people start, run and grow a business through online stores, brick-and-mortar locations and everything in between. That range means varied support needs: the case study notes that some merchants need guidance with basic setup, while others need to run sophisticated analytics queries.